To see the HTTP headers that come back from the Claude API, the author of a gardening advice app started rewriting one call by hand with a plain HTTP client. The rest of the app uses the Anthropic C# SDK.

The SDK already exposes them. Insert `WithRawResponse` immediately after the client, as in `client.WithRawResponse.Messages.Create(...)`, and the call returns the HTTP response. From that object the app reads headers with `TryGetHeaderValues` and the request id from `RequestID`. The parameters are the same `MessageCreateParams` as usual, and `Deserialize()` yields the normal `Message`.

```csharp
using System;
using Anthropic;
using Anthropic.Models.Messages;

AnthropicClient client = new();

using var response = await client.WithRawResponse.Messages.Create(new MessageCreateParams
{
    Model = "claude-opus-5-6",
    MaxTokens = 1024,
    Messages = [new UserMessageParam { Content = "When should tomatoes be staked?" }],
});

Console.WriteLine(response.RequestID);
Message message = await response.Deserialize();
```